**My manager asked me to trial self-hosted Claude Managed Agents, and I'm new to all of it. Who grants access, where can it run, and what's the basic idea?**

Request access from your Anthropic account team. If your Claude Console organization already has access, sign in to the Claude Console and switch to that organization. The software runs on your own infrastructure, which can be a cloud account or an on-premise data center, and you don't need to use Anthropic's hosted service first.

Claude Managed Agents runs Claude as an autonomous agent. You define an agent, start a session, and exchange events with the agent while it works. In the self-hosted option, you host the service and the sandboxes where the agent's tools run.